Agent Approval Check, part of anthropics/claude-code-action, is set up in two steps. Copy `examples/agent-approval-check.yml` into `.github/workflows/` in your repository, then add `agent-approval-check` to the required status checks on the protected branch. The action is designed to run alongside GitHub's native branch protection and does not replace it. Its README therefore advises that the same branch also require at least 1 approving review from someone with write access and enable "Dismiss stale pull request approvals when new commits are pushed".